Every time a terminal tool for database backups starts a login, the operating system hands it whichever port is free: 49731 on one run, something else on the next. Its maintainer can't know the number in advance, so there seems to be no return address to register for Claude account login.

Signing in with Claude (in beta, so parameters can change) handles this for desktop and CLI apps with a wildcard. Register the redirect URI once, with an asterisk where the port goes, and that registration accepts any port. Each authorization request then names the port that the tool is really listening on in `redirect_uri`.

```text
Registered:            http://localhost:*/callback
Sent in redirect_uri:  http://localhost:49731/callback
```

The asterisk belongs in the registration, and the real port belongs in the request. The pattern is open to desktop and CLI apps of either client type.